# Data processors and data handling arrangements on Claude Platform

Two things determine which data retention controls apply to a Claude deployment: who processes the data, and which arrangement the organization has.

**The data processor.** Anthropic fills this role on four platforms: the Claude API at `api.anthropic.com`, Claude Platform on AWS, Claude Models on Google Cloud (Anthropic managed), and Claude in Microsoft Foundry. On two other platforms, Amazon Bedrock and Claude Models on Google Cloud (Google managed), the cloud provider is the processor. Customers there find the equivalent controls in the provider's own data retention and compliance documentation. The cloud vendor's name alone does not settle the question: Google Cloud appears in both groups, and Claude Platform on AWS differs from Amazon Bedrock.

**The arrangement.** For the Claude API, Anthropic offers three:

1. Legacy zero data retention (Legacy ZDR)
2. HIPAA readiness
3. Enterprise Frontier Safeguards (EFS ZDR)

Coverage is decided feature by feature, and Anthropic's feature eligibility table shows which API features each arrangement covers.

**What Legacy ZDR promises.** Once the API response has been returned, Anthropic does not store the customer's prompts or the responses at rest. The promise has a stated exception: data can be kept where that is needed to comply with law or to combat misuse.

**A naming rule.** Two of the three arrangements have "ZDR" in their names. EFS ZDR is in beta, and during its rollout a plain "ZDR" in Anthropic's documentation refers to Legacy ZDR, unless it appears in the Enterprise Frontier Safeguards guide. A feature page outside that guide that mentions ZDR is therefore making a statement about Legacy ZDR.